`onMixedAudioRawDataReceived`, `onOneWayAudioRawDataReceived` and `onSharedAudioRawDataReceived` are the raw audio callbacks of `IZoomVideoSDKDelegate`, the session event interface in the Zoom Video SDK for Linux. Each one receives an `AudioRawData*`, the SDK's handler for PCM audio data. In the API reference of the partner-built Zoom plugin (anthropics/knowledge-work-plugins), the one-way callback is the only one of the three with a second parameter, an `IZoomVideoSDKUser*`.

```cpp
// Raw Audio
virtual void onMixedAudioRawDataReceived(AudioRawData* data_) = 0;
virtual void onOneWayAudioRawDataReceived(AudioRawData* data_,
                                         IZoomVideoSDKUser* pUser) = 0;
virtual void onSharedAudioRawDataReceived(AudioRawData* data_) = 0;
```